# How to download Anthropic's ZDR eligibility list with the Python SDK

A platform that offers zero data retention (ZDR) to its own customers, called end customers, can check their eligibility against a list that Anthropic publishes. The list comes in versions. Each version is one complete CSV file, and its ID begins with `elst_`.

Two requests retrieve it. Both depend on the `platform-efs-attestation-2026-11-05` beta, which the SDK and the CLI attach for you. They work only on the Claude API, so a company that serves its customers on a cloud platform sends them from its organization on the Claude API.

**Step 1.** Ask for the newest version under the `efs_edc_20261119` policy.

```python
client = anthropic.Anthropic()

page = client.beta.user_profiles.eligibility_lists.list(
    policy="efs_edc_20261119",
    limit=1,
)

for version in page.data:
    print(version.id, version.file.size_bytes, version.file.sha256)
```

Each version in `data` carries `type` (always `eligibility_list` here), `id`, `policy`, `created_at` and a `file` object holding `size_bytes` and `sha256`.

**Step 2.** Pass the returned `id` to the download method and save the file.

```python
file = client.beta.user_profiles.eligibility_lists.download(
    "elst_011CZkZEw1jJdr7oATSiWoB2"
)

file.write_to_file("eligibility_list.csv")
```

**Step 3.** Compare the saved file's size with `size_bytes` and its SHA-256 hash with `sha256`. A difference in either one means downloading the whole file again before you use it.

Run this procedure once for each version, however many end customers you need to check. If the API isn't an option, your Anthropic account team can send the list as a file; request the version's ID along with it.

The file is confidential under your Agreement with Anthropic. Checking eligibility is its only permitted use, and it goes only to people in your organization who need it for that work.